**Q: TypeScript, Claude Agent SDK: which fields on the streamed messages do I log to get clean, human-readable output?**

Branch on `message.type`. When it is `"assistant"` and `message.message?.content` exists, iterate over `message.message.content`. Note the nested `message.message`. Log `block.text` when `"text" in block`, which is Claude's reasoning, or otherwise `block.name` when `"name" in block`, which identifies the tool being called. A message whose type is `"result"` carries the final result in `message.subtype`.

```typescript
import { query } from "@anthropic-ai/claude-agent-sdk";

for await (const message of query({
  prompt: "Review utils.py for bugs that would cause crashes. Fix any issues you find.",
  options: {
    allowedTools: ["Read", "Glob"],
    permissionMode: "acceptEdits"
  }
})) {
  if (message.type === "assistant" && message.message?.content) {
    for (const block of message.message.content) {
      if ("text" in block) {
        console.log(block.text);
      } else if ("name" in block) {
        console.log(`Tool: ${block.name}`);
      }
    }
  } else if (message.type === "result") {
    console.log(`Done: ${message.subtype}`);
  }
}
```